Nothing asks for permission before a custom tool executes in Claude Managed Agents (beta) unless the tool was given its own policy. An agent whose toolset uses the `auto` policy, under which a call can pause for approval, still runs a custom tool unchecked when that tool has no policy set. To change this in the Anthropic C# SDK, assign the `PermissionPolicy` property on the `BetaManagedAgentsCustomToolParams` object that defines the custom tool.